**Reading the Claude API rate limit rows**

Messages API limits are organized as rows, and each row has its own requests per minute (RPM), input tokens per minute (ITPM), and output tokens per minute (OTPM). Models in one row draw on the same limits, and that sharing extends to any limit increase or workspace rate limit.

Four rows hold several models: Claude Fable 5.1 with Fable 5, Claude Opus 5.6 with Opus 5.5, Claude Sonnet 5.6 with Sonnet 5.5, and Claude Opus 4.x. The last covers Opus 4.8, 4.7, 4.6, and 4.5 (Opus 4.5 is deprecated on the Claude API). Fable 5.2, Opus 5, Sonnet 5, Sonnet 4.6, Haiku 5.5, and Haiku 4.5 each stand alone.

Many rows have identical numbers, shown here as RPM / ITPM / OTPM by usage tier. Matching numbers do not mean a shared pool.

| Rows | Start | Build | Scale |
| --- | --- | --- | --- |
| Fable 5.2; Fable 5.1 and 5 | 4,000 / 500,000 / 100,000 | 10,000 / 1,500,000 / 300,000 | 13,000 / 4,000,000 / 800,000 |
| Opus 5.6 and 5.5; Sonnet 5.6 and 5.5; Haiku 5.5 | 4,000 / 2,000,000 / 400,000 | 10,000 / 5,000,000 / 1,000,000 | 13,000 / 10,000,000 / 2,000,000 |
| Opus 5; Opus 4.x; Sonnet 5; Sonnet 4.6; Haiku 4.5 | 1,000 / 2,000,000 / 400,000 | 5,000 / 5,000,000 / 1,000,000 | 10,000 / 10,000,000 / 2,000,000 |

Opus, Sonnet, and Haiku rows therefore differ from each other only in RPM. Claude Mythos 5.2, Mythos 5.1, and Mythos 5 are outside both Fable rows and share a set of limits among themselves.